**A webhook handler fails on a body with no event ID**

Priya's webhook handler receives incident events from an MCP server and reads `eventId` from every POST. It sometimes fails on a body that has neither `eventId` nor `data`, and she suspects a server bug.

Those bodies are control envelopes, defined by the MCP Events extension (SEP-3415, created 2026-10-05, status Final). A server that uses webhook delivery POSTs two kinds of body to the same callback URL. A body with a top-level `type` field is a control envelope and carries `type` in place of `eventId` and `data`. A body without it is an `EventOccurrence`, the ordinary event.

Her handler should verify the signature and then branch on `type`, whose values are `gap`, `terminated` and `verification`:

```json
{"type":"gap","cursor":"<fresh>"}
{"type":"terminated","error":{"code":...,"message":...,"data":...}}
{"type":"verification","challenge":"<nonce>"}
```